**Timeline: from failing tests to a first implementation in Anthropic's test-driven development example**

The appendix (Chapter 08) of Anthropic's guide "Scaling agentic coding across your organization" walks through test-driven development with Claude Code. In this practice the tests are written before the code they check. The example project is a user authentication system in Python.

**Step 1.** Claude Code is asked for tests that cover registration, login, password reset and JWT (JSON Web Token) management. The guide shows the result as `tests/test_auth_system.py`.

**Step 2.** The developer runs the suite while no implementation exists:

```
pytest tests/test_auth_system.py -v
```

The guide expects every test to fail here, with an ImportError or something similar.

**Step 3.** The existing tests now become the target for the implementation:

```
claude-code --task "Implement the AuthSystem class to pass all the existing tests. Focus on security best practices for password hashing and JWT token management."
```

The file shown as Claude Code's response is `auth_system.py`. Its central class, `AuthSystem`, has seven public methods: `register`, `login`, `generate_access_token`, `generate_refresh_token`, `verify_token`, `request_password_reset` and `reset_password`. Next to it are a `User` class, holding an id, an email and a password hash, and two exceptions. `AuthenticationError` is raised when authentication fails, and `ValidationError` is raised when input validation fails. These are the four names that the test file imports:

```python
from auth_system import AuthSystem, User, AuthenticationError, ValidationError
```

**Step 4.** The same pytest command runs again, in what the guide calls the green phase, and the expected output is that all tests pass.